A contractor named Tomasz is writing his first Terraform block for a stored text note and wants the shortest version that will work. Which fields can he skip?

For `anthropic_beta_memory`, the Anthropic Terraform provider's resource for a text document at a path inside a memory store, three arguments are required: `content` (the text), `memory_store_id` (the store that holds it) and `path` (where it sits). Two are optional: `betas` and `precondition`. The provider's reference example uses only the required three, and it fills in the store ID by pointing at an `anthropic_beta_memory_store` resource rather than typing an ID by hand:

```terraform
resource "anthropic_beta_memory" "example_beta_memory" {
  memory_store_id = anthropic_beta_memory_store.example_beta_memory_store.id
  content         = "Re-run a failed job once before you investigate; a second failure is not a flake."
  path            = "/runbooks/flaky-jobs.md"
}
```

Tomasz can copy that shape and leave `betas` and `precondition` out.